**Q: What did attendees rate highest in the Claude SMB Tour exit surveys?**

The guided build session. Anthropic collected 635 exit surveys from the Claude SMB Tour, its free half-day workshops for small business owners, and that session was the most-cited highlight. It was the hands-on part of each stop, where roughly 100 owners opened their laptops and used Claude Cowork to automate something real in their business. The most common request in the surveys was more of it. Nearly two-thirds of attendees also asked for hands-on help implementing AI after the workshop. Lina Ochman, Anthropic's Head of U.S. SMB, reported these results on September 10, 2026.